**Decision guide: run the hand-written ruleset or the Claude-compiled one?**

In the Claude Cookbook guide "Content policy enforcement with Claude" (August 13, 2026), two rulesets exist for the same synthetic ad policy. One is compiled by Claude. The other, `rules.golden.json`, was written by hand and is called the golden ruleset. Compilation happens only once per policy change, so it runs on Opus; the per-item extraction call, which grows with volume, runs on Sonnet.

**First, confirm that both cover the same policy.** Every rule names its policy clause in `policy_ref`, so a set difference in Python shows the gaps:

```python
g_refs = {r["policy_ref"] for r in golden["rules"]}
c_refs = {r.get("policy_ref") for r in compiled["rules"]}
missing = sorted(g_refs - c_refs)
extra = sorted(c_refs - g_refs)
```

The guide's run found no missing clauses and no extra ones.

**Choose the golden ruleset when results must repeat from run to run.** The notebook does this with `active = golden`, and all its later steps use `active`.

**Choose the compiled ruleset when its way of checking clauses suits the policy.** It typically covers the same clauses but often depends more on derived fields, which are fields that the model judges during extraction. For the clause requiring a responsible-drinking message, it may judge the meaning of the ad's text where a brittle regex would otherwise be used. That is arguably better. The cost is that more of the policy surface rests on model judgment.

Neither choice is made for the policy owner. Because the rules are an artifact, the owner can read which clauses rely on derived fields and decide whether the trade-off is acceptable. Switching means swapping `compiled` in as the active ruleset.